**Decision guide: what to do after a Claude Messages API response stops**

The `stop_reason` field on a response says why Claude stopped generating. The right follow-up depends on its value and on which features the request uses.

**Is the value `tool_use`?** Claude is calling a tool. For most applications the SDK tool runner is the simpler choice: it runs the tools, drives the loop, formats results and retries, all with much less code than a handwritten version.

**Are any of the tools async?** An async tool call can still be running when a response ends. In that case skip both the tool runner and the basic manual loop, because neither supports such tools. A basic loop quits as soon as the stop reason is something other than `tool_use`, which can leave a call outstanding. Build a dedicated async tool loop.

**Is the value `max_tokens`?** The output limit cut the answer short. One remedy resends the original prompt, followed by the text gathered so far as an assistant message, followed by a user message like "Please continue from where you left off." Keep going until a different stop reason appears, with a cap on attempts such as three.

**Does the request enable Resumable Messages (beta)?** This feature lets a turn span several requests. It leaves the unfinished block out of `content`, which means the gather-and-continue remedy can lose text. Resume the turn with the feature's own procedure.

**Is the value `refusal`?** Claude declined to respond. Read `stop_details`, then retry on a fallback model, meaning a second model that receives the refused request. The retry can happen server-side or in your own client.